# Design note: mapping our users to Managed Agents vaults

**Context.** Our product runs Claude Managed Agents sessions on behalf of logged-in users, who connect their own GitHub, Linear and Slack accounts.

**Decision.** Each user gets one vault, the Managed Agents container for a single person's credentials. We register it once and pass its ID on every session we create for that user, which keeps one person's tokens isolated from the rest.

**Creation.** The call uses the Anthropic Python SDK's `client.beta` namespace:

```python
from anthropic import Anthropic

client = Anthropic()

vault = client.beta.vaults.create(
    display_name="Cookbook demo user",
    metadata={"internal_user_id": "u_demo_001", "team": "engineering"},
)
print(f"vault: {vault.id}")
```

The two arguments serve different readers. Teammates browsing the Console see `display_name`. Our backend relies on `metadata`, a dict in which we store the internal user ID so that any vault can be traced to its row in our user database.

**Consequences.**

- We do not operate a secret store for these tokens.
- Our requests do not carry tokens each time; sessions refer to the vault by ID.
- The audit trail is tied to the vault. Combined with the user ID in `metadata`, this tells us which end user an agent was acting for.

**Housekeeping.** With a vault per user and new sessions created over time, the workspace will keep accumulating resources. Managed Agents provides five lifecycle verbs for managing that growth: list, retrieve, update, archive and delete. Our maintenance work will be written in terms of those five operations.